Seeing `patched` tells you that the SMTP password reached the Secret of a self-hosted Claude Managed Agents server on Kubernetes, with the other keys preserved. First enter the password with this command alone, so shell history never records it:

```bash
IFS= read -rs SMTP_PASSWORD
```

Next comes the merge patch:

```bash
[ -n "$SMTP_PASSWORD" ] && printf '{"data":{"CMA_MAIL__PASSWORD":"%s"}}' "$(printf %s "$SMTP_PASSWORD" | base64 | tr -d '\n')" \
 | kubectl -n cma-server patch secret cma-server-keys --type merge --patch-file /dev/stdin
unset SMTP_PASSWORD
```

Check the target name beforehand. A values file with `earlierNames: true` calls for the earlier names, and a configured `server.secretName` replaces `cma-server-keys`.